Sofia manages e-commerce for a tea importer that already has a payment flow it trusts. She wants to know whether adding a shopping assistant means replacing it, and how much of the generated project her team is supposed to edit.

The `/scaffold-commerce-agent` command in the commerce-builder plugin generates no payment or order-placement code. The `checkout` tool renders the cart for the host's own flow, so the importer's payment steps stay where they are.

Several other parts are left alone too. The fencing and provenance gates come with the executor and runtime imported from the anthropics/commerce-agents packages, and they stay on; the commerce-trust-safety skill covers them, identity included. Skills are copied unchanged. The prompt, tools, and index are built once per process, with the layer table in the commerce-architecture skill and the cache rules in commerce-prompt-caching.